**Finding statement discrepancies and comparing budget with actuals**

Parsing a bank statement to spot discrepancies is one accounting job, and combining outside data with ledger software records for a budget vs. actual analysis is another. Both run on Claude in Campfire's accounting platform, according to Anthropic's case study. The first is Campfire's automated bank reconciliation, and the second is its intelligent data integration, which merges external data with Campfire's records.